# Review: a status line that defeats Claude prompt caching

**The change under review.** A ticket agent built on the Claude API uses prompt caching, with cache breakpoints marking what to cache. A patch adds the current time and queue position to each request. In outline, the request now looks like this:

```text
system:            [time, queue position] + fixed instructions   <- breakpoint
earlier turns
previous user turn                                               <- breakpoint
newest user turn                                                 <- breakpoint
```

**Breakpoints: approved.** One on the system block and one on each of the two latest user turns is the arrangement that Claude Code's Claude API skill produced on the code Anthropic used for its caching measurements.

**Status line position: change requested.** The time and queue position differ on every call, and they now come ahead of the stable prefix. Every request therefore becomes a full cache write. Anthropic tested this pattern: a status line of 25 tokens at the front of the system prompt made each request write the whole conversation. On the 5-minute cache those writes are billed at 1.25x the input price, while a read would cost a small, model-dependent fraction of the input price.

**Suggested layout:**

```text
system:            fixed instructions                            <- breakpoint
earlier turns, unchanged
previous user turn                                               <- breakpoint
newest user turn                                                 <- breakpoint
                   [time, queue position]
```

The status line goes at the end of the newest user turn, after the final breakpoint. In Anthropic's test, that placement left the cache read intact.

**Follow-up for the history code.** Do not strip or refresh status lines in past turns. Each earlier turn should be resent exactly as it was first sent, with its old status line in place.